**Retina fix for computer use: shrink the screenshot and halve the coordinates?**

*Porting my agent to macOS. I was going to do both to be safe.*

Pick one, since they're alternative corrections for the same mismatch. macOS Retina displays capture at a device pixel ratio of 2, so a screenshot has twice the resolution of the logical screen coordinates. Claude's computer use tool returns coordinates in the pixel space of the screenshot it received.

- **Downscale first:** shrink the screenshot by 2x before sending it, so the image matches the logical coordinates.
- **Adjust afterward:** send the screenshot at its captured size and halve the coordinates Claude returns before issuing the click.

With the second option, the full-size image still has to fit your model's image size limits.